# Modeling Claude's thinking blocks as TypeScript types

An application that renders Claude Messages API responses needs to know which blocks in `content` carry reasoning. These hand-written TypeScript types cover the two kinds:

```typescript
type ThinkingBlock = { type: "thinking"; thinking: string; signature: string };
type RedactedBlock = { type: "redacted_thinking"; [key: string]: unknown };

function isReasoning(block: { type: string }): boolean {
  return block.type === "thinking" || block.type === "redacted_thinking";
}
```

**Why two string fields?** `thinking` is for people: it holds readable text, which is a summary when the thinking `display` value is `"summarized"`. `signature` is for the API and contains the complete thinking, encrypted. Don't validate `thinking` as non-empty, because `""` is possible with every `display` value and a signed block stays valid.

**Why does the guard test two types?** If part of the reasoning is redacted for safety, the API can send `redacted_thinking`, which has encrypted data and no text. It goes back to the API like any thinking block. A guard matching only `"thinking"` would lose it silently and break the turn.

**Why not merge the redacted case with the empty one?** They have different causes. `display: "omitted"` yields an ordinary `thinking` block whose text is blank, while redaction yields its own block type. Filling a blank block with placeholder text accomplishes nothing on the next request, as the API disregards it.

**Why an array rather than an optional field?** A response may have zero thinking blocks, one, or several consecutive ones, each holding either reasoning or a single progress update. They lead `content`, before `text` and `tool_use` blocks, but with server tools further ones can appear after a tool result in the same response. Run `isReasoning` over the entire array.